When an MCP server has asked for input under a key such as `github_login`, the client must answer under that identical key, and it must do so for every key in the server's `inputRequests`. Model Context Protocol proposal SEP-2322 (Multi Round-Trip Requests, created 2026-02-03) puts the answers in an optional `inputResponses?: InputResponses` map, beside an optional `requestState?: string` that goes back to the server. The type holding both is `InputResponseRequestParams`, an extension of `RequestParams` that any client-initiated request may include.

```json
"inputResponses": {
  "github_login": {
    "action": "accept",
    "content": {
      "name": "octocat"
    }
  }
},
"requestState": "foo"
```